**Which categories search for gmail, figma, datadog or google calendar**

Searching the MCP directory for an email connector uses gmail, outlook and email, the terms listed under the `email` category. The terms figma, sketch and design fall under `design-graphics`, and datadog, grafana and analytics fall under `analytics-bi`. The `calendar` category has just two terms, google calendar and calendar. Each list serves as the keywords for the `search_mcp_registry` tool, and all four are set out in the MCP reference of the cowork-plugin-customizer skill, part of Anthropic's cowork-plugin-management plugin.